Two Kubernetes clusters serve a seed catalog's plant-advice agents, and the team wants to reuse one server values file for both when leaving release 0.15.0. A look at the clusters shows a difference: one server Deployment is named `cma-onprem`, and the other is named `cma-server`.

In self-hosted Claude Managed Agents, that difference decides the value of `earlierNames`, which `helm upgrade` requires in the server values file when coming from 0.15.0 or earlier.

| Server's Deployment name | `earlierNames` |
| --- | --- |
| `cma-onprem` | `true` |
| `cma-server` | `false` |

The two clusters therefore need different values. The setting isn't a one-time switch: the team keeps it in place for later upgrades. On the cluster set to `true`, commands must use the earlier object names.